**Getting the rest of a long list**

Ingrid, a backend developer, needs every request for a higher Claude spending cap that her organization can list. After the first batch she tried asking for page number 2, as she does with other services, and that is not how this call moves forward.

The Claude API's List Spend Limit Increase Requests endpoint, `GET /v1/organizations/spend_limit_increase_requests` in the beta organization part of the API reference, uses cursor pagination. Each response includes `next_page`, which is a string or null. The string is an opaque cursor: a token that Ingrid copies unchanged and does not parse or build herself. She passes it in the optional `page` query parameter:

```
GET /v1/organizations/spend_limit_increase_requests?page=<value of next_page>
```

The first call leaves `page` out. Her loop repeats with each new cursor and stops when `next_page` is null, since there is then no cursor to send.